**New to Claude Tag. How long can a credential's name be, and how many hosts and paths can I list?**

For a Bundle credential in the Claude Tag API (beta, Claude Enterprise only), three limits cover this:

| Field | Purpose | Limit |
| --- | --- | --- |
| `display_name` | The credential's name | 255 characters |
| `allowed_hosts` | Hosts that get the credential | 1–100 entries |
| `path_prefixes` | Paths that get the credential | 8 entries, up to 128 bytes each |

The name is measured in characters, while each path prefix is measured in bytes. You need at least one host, but `path_prefixes` is optional and defaults to every path. Going outside any of these limits returns `400` with no error code.